**When did the Anthropic Go SDK get the speed parameter?**

*A colleague mentioned a speed setting on Messages, but I can't find it in our copy of anthropic-sdk-go 1.80.0. Are they mistaken?*

Your colleague is right, and your version is too old for it. The `speed` parameter for Messages was added in version 1.82.0 of the Anthropic Go SDK, released on 2026-10-15, along with a matching `usage.speed` field. Since 1.80.0 dates from 2026-10-09, you'll need to upgrade to see either one.

Version 1.82.0 carried a spend-limit change too: it began returning a Console organization's usage-tier spend cap as a spend limit, and that limit is read-only.